Publishing the app on Marketplace is the fix when the Zoom Meeting SDK for Web blocks a join across accounts. The Zoom plugin for Claude, found in Anthropic's knowledge-work-plugins repository, states this in its error-code reference and adds a pointer to 6.1 of the ToS. A blocked cross-account join is returned as error `4011`, whose name is NOT_ALLOW_CROSS_JOIN.